**Activate and Test setup are the same request**

The activate request in the Admin API asks Anthropic to check a Google Cloud Storage bucket set up for customer-owned storage, part of Enterprise Frontier Safeguards (beta). It carries no body. In Python, you pass the ID of the External Storage, Anthropic's record of the bucket:

```python
import anthropic

client = anthropic.Anthropic()

storage = client.beta.organization.external_storage.activate(
    "estrg_01SDCCSbTxrXDpWc1phhtcfK"
)

print(f"status: {storage.status.type}")
```

When every check passes, this prints `status: available`. Clicking **Test setup** in the Claude Console sends this same request.